**`Stop` hook output and exit code**

A `Stop` hook is a command that the Claude Code engine runs when Claude finishes responding, and both its output and its exit code can keep the turn going. In a Claude Desktop SSH remote session, an alert script that is registered as a hook on the SSH host should therefore print nothing and exit with code 0.